The trial card format in the Clinical Trial Forecast skill's `trial_checklist_condense` prompt opens with a bold header and then lists its fields, separated by middle dots:

```
**NCT / acronym — asset (mechanism), sponsor** · phase/status · N · design (comparator, background therapy) · population · primary endpoint@timepoint · headline results per arm (responder n/N or mean±SD, placebo-adjusted difference with CI) or expected readout · met primary? · sites/countries · data-quality / estimand notes · why it matters for: {{goal}}
```

Here `{{goal}}` is the placeholder for the report goal, so the final field ties the trial to what the report is for.